**Finance is asking whether refused Claude API calls land on our bill or the customer's under linked billing. Also, what should I be recording when one happens?**

They land on neither. Under Claude Platform OAuth linked billing (beta), a request that the Claude API refuses before Claude starts a reply bills no one. Note the condition: this covers refusals that come before the reply begins.

For each refused request, log two things: the whole `error.message` and the request ID. The ID is in the `request-id` header on `/v1/messages` and in `x-request-id` on `/v1/chat/completions`, except that a `401` for an access token uses `request-id` on both. Anthropic support asks for a refused request's ID when the cause is something you can't see.